**Checkpoint 1 and the cost of generating too early**

The social-content-engine skill, part of Anthropic's small-business plugin in the repository anthropics/knowledge-work-plugins, plans posts on a content calendar and then creates graphics with Canva autofill, which fills a template's fields with supplied values. Between planning and creation sits Checkpoint 1, the owner's approval of the calendar. The skill's gotchas file instructs Claude to present the calendar table first and to hold off on every Canva API call until the owner has explicitly said "looks good".

The reasoning rests on cost. Generating 10+ Canva designs takes API calls, time and user attention. Should the calendar carry the wrong dates or the wrong channels, or should the owner change their mind about a theme, all of that work is discarded. The file therefore describes the calendar checkpoint as "the cheapest place to catch misalignment." Its example of skipping the step has `POST /autofills` called for all 12 posts straight after the brief arrives, only for the owner to say: "Oh wait, I didn't want any posts the week of the 15th, I'm traveling."

Starting too early has a second consequence, which concerns the content of the designs and not their schedule. The gotchas file says that Canva autofill silently renders empty placeholders when a field value is missing or when the referenced `asset_id`, the identifier of an uploaded image, doesn't exist. What comes back is a professional-looking template with blank white rectangles where the product photo and headline should be. In the file's example, half the designs return with empty image placeholders because product photos weren't uploaded first.